Including `bash_20250124`, the current version of the Claude API's bash tool, in a request adds a fixed number of input tokens for the tool's definition. The amount depends on the model: 325 tokens on Claude 4.7 and later models and on Claude Mythos Preview, and 244 tokens on Claude 4.6 and earlier models. This count is separate from the tool use system prompt, a per-model cost that applies whenever a request contains any tool, so both costs appear in a request that offers bash.